**Q: Won't instant failures drag my latency numbers down? If my server rejects half the calls immediately, the MCP Inspector's p50 would look great.**

That can't happen, because the load test keeps the two groups separate. `latencyMs` covers successful calls only, and `errorLatencyMs` covers failed calls only. Failures that return instantly land in the second object, so they can't make a struggling server look fast.

Latency is measured per call, on the client, in milliseconds. If you parse the JSON summary, handle missing data: either field is `null` when it has no calls. A run with no failures has `errorLatencyMs` set to `null`, and a run in which nothing succeeded has `latencyMs` set to `null`.